Older Managed Agents (beta) agent configurations that pair a fast-mode request with Opus 4.7 or Opus 4.8 fail with an error. The cause is the removal of fast mode from those two models, and the offending field is `speed: "fast"` in the `model` object. One fix drops that field. The other switches `id` to a model that supports it: Claude Opus 5 on the Claude API alone, or Claude Opus 5.5 on the Claude API or Claude Models on Google Cloud (Anthropic managed).

```typescript
model: { id: "claude-opus-5-5", speed: "fast" }
```